**Which task settings are on disk and which are not**

Trying to change when a local Claude Code Desktop task runs, which folder it uses, or whether it is enabled by editing a file won't work, because those three settings aren't stored in the task's prompt file. Use the **Edit** form for them, or ask Claude. What the file does carry is the prompt as its body, preceded by `name` and `description` in YAML frontmatter:

```markdown
---
name: daily-review
description: Daily code review
---
Only review today's commits.
```

That file is the task's `SKILL.md`.